**Nowhere to paste the key**

A new hire on a warehouse-inventory team has been handed the server API key that the team's code uses to call `https://cma.example.com`. He wants to look at agents in a browser, and he is hunting for both a dashboard URL and a field for the key.

With self-hosted Claude Managed Agents, the browser interface is the console, and it lives at the address applications already call. He opens `https://cma.example.com/`, clicks **Continue with SSO**, and signs in through the company's identity provider.

The key won't help him here, because the console doesn't accept the server API key. People enter through single sign-on (SSO), which an administrator sets up once for the server. After he signs in, his role determines which agents and sessions appear.